**Q: My family is spread over a few countries and we all need ID pictures. I think the Passport & ID Photo plugin handles Italy and India as well as the US. Have I got that right?**

Yes, all three are covered. The Claude marketplace listing for the Passport & ID Photo plugin names these formats: US, EU/UK/Italy, Canada, India, China, Japan and Australia. Italy appears grouped with the EU and the UK as the single entry "EU/UK/Italy", while India and the US are each named separately. The plugin takes a photo from your MegaScenes library, then crops and sizes it at 300 dpi to whichever of those formats applies.